Priya maintains internal tooling for a logistics company and has been asked to package her team's scripts as shortcuts that colleagues can type inside Claude Code. She wants working samples to copy from before writing her own.

Anthropic's claude-plugins-official GitHub repository has them. The plugin-dev plugin there contains a command-development skill, and that skill's `examples/plugin-commands.md` file collects ten example slash commands for Claude Code plugins. They are a simple plugin command, script-based analysis, template-based generation, a multi-script workflow, configuration-driven deployment, agent integration, skill integration, a multi-component workflow, a validated input command and an environment-aware command.

The file describes them as practical examples that demonstrate plugin-specific patterns and features. Priya can open `plugins/plugin-dev/skills/command-development/examples/plugin-commands.md`, find the pattern closest to each of her scripts, and adapt it.